A Go service at a courier-dispatch startup reads each project's remote address from its git config and passes it straight to the agent platform. Addresses such as `git@github.com:org/repo.git` and `https://github.com/org/repo.git` are all refused.

In Claude Managed Agents (beta, header `managed-agents-2026-04-01`), the `github_repository` resource that mounts code into a session has two required fields. `type`, spelled `Type` in Go and C#, must be `"github_repository"`. `url`, spelled `URL` in Go and `Url` in C#, must be the HTTPS address in the form `https://github.com/<owner>/<repo>` with no `.git` suffix. Every other form, SSH URLs included, is rejected with an `invalid_request_error`.

The service should extract the owner and repository name and rebuild the address before sending it. A minimal valid resource in JSON form is:

```json
{"type": "github_repository", "url": "https://github.com/org/repo"}
```